A paralegal is checking a renewal entry produced during a software subscription review and needs to know what a complete entry looks like. The saas-msa-review skill, part of the commercial-legal plugin in Anthropic's claude-for-legal repository, lists the fields that the renewal-tracker skill's register expects when Claude hands over a SaaS agreement. The twelve fields cover the other party, the agreement title, the dates, how the renewal works, pricing, the business owner, an ID if one is available, and a status set to `active`:

```yaml
counterparty:         [name]
agreement:            [title]
signed_date:          [ISO date]
initial_term_end:     [ISO date]
renewal_mechanism:    [e.g., "auto-renew annual"]
notice_period_days:   [integer]
cancel_by_effective:            [ISO date — initial_term_end minus notice_period_days]
price_on_renewal:     [mechanism as written]
annual_value:         [integer, if stated]
business_owner:       [email, if known]
clm_id:               [id if available]
status:               active
```

The complete schema is in `skills/renewal-tracker/references/renewal-register.yaml`.